**MCP specification version 2026-07-28 for elicitation in Claude**

Version 2026-07-28 of the Model Context Protocol (MCP) specification is the one to target when a remote server uses elicitation in Claude, meaning form or link requests for the person's input during a tool call. The same endpoint should keep serving older versions as well. Some Claude connections go straight to the older `initialize` handshake without asking first, and a server that speaks only 2026-07-28 can't answer them. On 2025-11-25 and earlier, a server shouldn't rely on forms or links in Claude.